The **Link the account and accept the terms** step of Amazon Bedrock zero data retention (ZDR) setup for end customers can go wrong in these ways, each with its own remedy:

* **The admin's 10 minutes in the Anthropic Verification Portal ran out:** Request access in AWS again.
* **The AWS account is linked to another organization that holds your user profiles:** Request access again, and sign in to that organization.
* **It's linked to another organization that doesn't hold them:** Contact your Anthropic account team.
* **The portal doesn't show the terms:** Contact your Anthropic account team.